An aquarium-maintenance service has a helper that turns water-test readings into dosing schedules. Its developer assumed that switching to a newer Claude model meant rebuilding the helper from scratch and copying every instruction over by hand.

In Claude Managed Agents (beta), the existing agent is updated instead. Retrieve it first: the update call takes that agent's `id` and current `version`, and the retrieved object shows which model settings are in place. With the Python SDK:

```python
updated_agent = client.beta.agents.update(
    agent.id,
    version=agent.version,
    model={
        "id": "claude-opus-5-6",
        "effort": "medium",
        "inference_geo": "us",
    },
)

print(updated_agent.model)
```

Here `effort` sets the effort level for Claude Opus 5.6, and `inference_geo` pins where inference runs. Both values are examples to change or remove. The `model` value is replaced as a whole, so any setting left out resets.